**Q: I want to encode Zoom Video SDK frames off the callback thread on Linux. I assume I just pass the frame pointer to my worker thread with no extra calls. Is that the recommended pattern?**

No. The Zoom plugin's Video SDK Linux guide (anthropics/knowledge-work-plugins) uses reference counting for asynchronous processing of a `YUVRawDataI420` frame, the object that carries raw video. The order is fixed: check `data->CanAddRef()`, and if it returns true, call `data->AddRef()` to take a reference. Process the frame in the background thread, and call `data->Release()` when that work is done.

```cpp
virtual void onRawDataFrameReceived(YUVRawDataI420* data) override {
    if (data->CanAddRef()) {
        data->AddRef();
        // Process in background thread
        data->Release();
    }
}
```